Ben facilitates a discussion-focused Model Context Protocol (MCP) group and worries he must produce quarterly reports and a deliverables tracker like the code-producing groups do. He also wonders why the same rulebook applies to him at all.

SEP-2149, the Final process proposal created 2025-01-15, covers both Working Groups, which produce concrete deliverables, and Interest Groups, which facilitate discussion, in one governance framework. The two serve different purposes but share operational needs: leadership, meeting requirements, communication channels and escalation paths.

Ben's Interest Group has lighter requirements in three respects: no formal decision authority, no deliverables tracking and no quarterly reporting. He still follows the shared rules on meetings and channels, and he should keep the charter and member list current. Changes made after SEP-2149 was finalized are not reflected in it.